**Q: My proof gives a bound for all Dirichlet series with a certain property, and plugging in ζ would yield Lindelöf. Would the math-olympiad verifier patterns count that strength in the proof's favor?**

No, they treat it as a sign of an error. This case is the example of what Pattern 4 catches in verifier_patterns.md, from the math-olympiad plugin in Anthropic's claude-plugins-official repository. Pattern 4, "Would it prove a famous open problem?", describes a bound "for all Dirichlet series with property P" that, applied to ζ, would prove Lindelöf. Its diagnosis is that the proof treated arithmetic input as generic. The pattern directs you to the step that uses the generic property, where you ask whether ζ actually has it.